`aws bedrock-agentcore-control` is the AWS CLI command group that the archived Long-Horizon Coding Agent demo (anthropics/riv2025-long-horizon-coding-agent-demo) uses to manage AgentCore runtimes in place of the `agentcore` CLI, which its `LEARNINGS.md` reported as broken. The workaround lists three commands:

```bash
aws bedrock-agentcore-control create-agent-runtime ...
aws bedrock-agentcore-control update-agent-runtime ...
aws bedrock-agentcore-control get-agent-runtime ...
```

Makefile targets in the project, including `make deploy-infra` and `make update-runtime-env`, already call the AWS CLI. The broken tool therefore affects only ad-hoc commands.